Amara reviews most of the pull requests in one corner of the Model Context Protocol (MCP) project, but after approving them she has to ask someone else to merge. She became a Member, the ladder's role for established and active contributors, four months ago.

What she is after is the Maintainer role in the contributor ladder of SEP-2148, created on 2026-01-15. A Maintainer is an area steward with operational responsibility, and the key privileges are merge rights and release participation. The minimum timeline is 6+ months as a Member.

At four months, Amara has not yet met that minimum. Reaching six months will not promote her automatically, because advancement is discretionary and may take longer. Moving sooner would require explicit Core Maintainer approval with a documented rationale. SEP-2148 has Final status and reflects the design as accepted, without later changes.